**Q: My understanding is that Zoom RTMS only switches transcript languages if I opt in with `enable_lid: true`, so leaving the field out keeps it on one language. Right?**

No, omitting it does not pin the language. According to the RTMS data types reference in the Zoom plugin's rtms skill (in Anthropic's knowledge-work-plugins repository), a transcript media handshake that leaves out `enable_lid` gets the same behavior as one that sends `enable_lid: true`. In both cases RTMS can automatically switch languages during transcription.

`enable_lid` is the boolean switch for Language Identification. To stop the switching you have to send `enable_lid: false` explicitly, which keeps RTMS on the requested language given in `src_language`.